**Rollout note for Owners: Claude Sheets on Team and Enterprise plans**

Claude Sheets is a spreadsheet built into Claude that people and Claude edit together. It is a beta feature of the Pro, Max, Ultra, Team, and Enterprise plans. This note covers what Owners and Primary Owners of Team and Enterprise organizations control.

*Defaults.* A Team organization has Claude Sheets on from the start. An Enterprise organization has it off until someone turns it on.

*The switch.* Owners and Primary Owners turn it on or off in Organization settings > Artifacts, under Templates. Artifacts must also be on for the organization. An admin can additionally turn off Sheets in Organization settings > Capabilities.

*Limiting access.* On Enterprise plans, after Claude Sheets is on, custom roles can restrict it to specific groups.

*Usage.* Work that Claude performs in a sheet counts toward the plan's usage limits, the same as other work with Claude.

*Sharing behavior to explain to members.* Each sheet begins as private to the person who made it. That person shares it by opening the sheet and clicking "Share." Recipients with "Can edit" access can work in it together with the creator and Claude. For people outside the organization, some options are unavailable, and comments are among them. A sheet set to "Anyone with the link" is view-only for those visitors, and it opens only if they are signed in to Claude.